An administrator at an HR-tools company is asked to prepare its Claude organization so that customers can choose who holds their safety data. The company already has a Business Associate Agreement (BAA) with Anthropic and Legacy Zero Data Retention (ZDR). Her shortcut would be to state that the existing organization carries no protected health information (PHI) and carry on.

That shortcut is ruled out. The feature she is preparing is Enterprise Frontier Safeguards (EFS) for customers, in beta, which keeps safety data in a bucket held by the company or the customer. A company with both a BAA and Legacy ZDR uses EFS in a new organization. It does not confirm that its current organization is free of PHI, whether in the Verification Portal or through its Anthropic account team.